**Q: Matching effort labels means roughly matching cost across Claude models, yes or no?**

No, at least not for Claude Opus 5.5 and Claude Fable 5.2. Effort is the setting that trades cost for intelligence, and the same label came with different bills. On Anthropic's internal agentic-coding benchmark of 370 repository tasks, Claude Opus 5.5 at `medium`, its default, cost $0.84 USD per attempt. That was less than two thirds of the per-attempt cost of Claude Fable 5.2 at `medium`.

Treat the Claude Fable 5.2 side with some caution. Its `medium` result is a single run with one attempt per task, and 369 of the 370 tasks were scored because one failed a setup check. Also, `medium` is a step down for Claude Fable 5.2, whose default on the Messages API is `high`.